Complex multi-agent workflows, run every day by employees in Claude Code, were the setting for one customer's judgment of an Anthropic model. In a quotation on Anthropic's Claude for financial services page, that customer said the model handles those workflows and needs fewer turns than prior models while delivering more capable engineering. The model it was describing is Claude Fable 5.